**How `agentpolicy resume` clears refused work items**

`agentpolicy resume` in the openshell-policy reference (anthropics/claude-quickstarts) cleans up after a stop. During the stop, each covered session handed out by the Claude Managed Agents API is refused, and its work item stays in the `stopping` state, which nothing releases on its own. `resume` force-stops those items and sends `user.interrupt` to each such session, closing the tool call it was refused on so that its next message runs. These API calls, like those of `stop` and the reviewer, use the operator's own credentials from `ant auth login` or `ANTHROPIC_API_KEY`. Lacking credentials, they complete the rest and report what was not done.